Valuation reviewer is Anthropic's pre-built agent template for checking valuations. It tests them against comparables, against methodology, and against the firm's review standards. Anthropic groups it under finance and operations in its set of ten finance agent reference architectures for Claude, each of which bundles the skills, tools, and data connections a specific workflow needs into a template that firms can customize.